An agent that has just received an event may want to respond with tool calls, but the event itself never authorizes them, and each call is subject to ordinary MCP authorization. The flow of events is guarded too. Losing access ends the subscription, because the server re-checks permission when it delivers, in addition to confirming at subscribe time that the principal is allowed to use the requested arguments. The Beta MCP Events extension (`io.modelcontextprotocol/events`) describes this approach as authorization at every step.